To let Claude work with a library of scientific databases and models on their own computer, an individual user starts by downloading the Claude Desktop App. Inside the app, Settings > Extensions has a "Browse extensions" button that leads to the available desktop extensions. Selecting "ToolUniverse" there and clicking "Install" adds the ToolUniverse integration. Members of a Team or Enterprise organization that restricts desktop extensions with an allowlist follow the same path once their Organization Owner has added ToolUniverse.